**How do I guarantee that tool calls follow my schema?**

*My backend expects tool calls with the right name and with arguments that fit the JSON schema I wrote. Does the Claude API have a switch that enforces this?*

Yes, it is the `strict` field. In the Claude beta Messages API, setting `strict: true` on a custom tool guarantees schema validation on tool names and inputs. The field is an optional boolean in the tool definition, alongside `name` and `input_schema`, so you set it on each tool that needs the guarantee.

```json
{
  "name": "create_invoice",
  "input_schema": {
    "type": "object",
    "properties": {"amount": {"type": "number"}},
    "required": ["amount"]
  },
  "strict": true
}
```